Live sessions can lose their files if you prune Docker volumes under self-hosted Claude Managed Agents on Docker Compose. To gain space without that risk, first decide how bad the shortage is. When the disk is completely full, follow the manual recovery for a full disk. When space is only low, remove the volumes of archived sessions and of sessions past the idle limit with `cma-clean-workspaces`, which deletes those volumes' files permanently.